Status 400 comes back each time a retirement-speech writing service launches a job with a goal attached. Jobs that carry only the customer's anecdotes start normally. The developer had stated the goal but left out the criteria for judging it, meaning to add them later.

That omission causes the rejection. In Claude Managed Agents (beta), a session is an agent instance within an environment, and `initial_events` is the list of events sent to it at creation. A `user.define_outcome` event in that list must include a `rubric`. Without one, the create request is rejected with a 400 status, and because validation is all-or-nothing, no session exists afterwards.

Sending the event at creation doesn't relax any rules: it is accepted under the same conditions as a `user.define_outcome` sent to an existing session. The developer adds the `rubric` and keeps to one such event in the list.